# Version and beta values when retrieving a tag key

A request for one of an organization's claude.ai project tag keys can state a version and has to name a beta. The version goes in as a string, such as `2026-10-21`, and may be left out; its header is `anthropic-version`. The betas go in as an array of `AnthropicBeta` values under the header `anthropic-beta`, which always needs `ce-project-tags-2026-10-09` here. These are the two headers defined for the Claude API's Get Project Tag Key endpoint, part of the beta Admin API for project tags offered to eligible Claude Enterprise organizations.